**Q: I volunteered to handle the agenda and notes for an MCP interest group call. What's expected of me?**

Every Model Context Protocol (MCP) working group or interest group meeting must have a public agenda, and that agenda must link Project Policies. Before the meeting, the agenda or a link to it should be posted as a GitHub Discussion in the Meeting Notes category of the `modelcontextprotocol/modelcontextprotocol` repository. Afterward, the notes must be published to that same discussion within 48 hours.

The meeting runs under the Code of Conduct and the Antitrust Policy. The Antitrust Policy's Conduct of Meetings section requires agendas and minutes, so neither document is optional.